`default_inference_geo` and `allowed_inference_geos` are workspace settings that come into play when a Claude Managed Agents (beta) session overrides `model` through `agent_with_overrides`. The override replaces the agent's `model` object in full, including any inference geo pin, which fixes the geography serving model requests. If the override contains `inference_geo`, that value pins the session. If it doesn't, the agent's pin is cleared and the session follows `default_inference_geo`. The overridden value is checked against `allowed_inference_geos` at session creation.